Adobe Workfront is a plugin listed in the Claude marketplace on claude.com, where it carries the tagline "Manage planning, projects, tasks, and approvals". With it, a user can search, summarize, create and update several kinds of Workfront items directly from Claude. Those items are projects, tasks, workspaces, planning records and approvals.